**Q: Which tool names can appear in a `server_tool_use` block on the Claude API's beta Messages endpoint? Can it be any string?**

No, the `name` is limited to eight values:

- `advisor`
- `web_search`
- `web_fetch`
- `code_execution`
- `bash_code_execution`
- `text_editor_code_execution`
- `tool_search_tool_regex`
- `tool_search_tool_bm25`

Besides `name`, the block needs `type: "server_tool_use"`, an `input` map, and an `id` that matches `^srvtoolu_[a-zA-Z0-9_]+$`, which means it starts with the prefix `srvtoolu_`. Both `cache_control` and `caller` are optional.

```json
{
  "type": "server_tool_use",
  "id": "srvtoolu_abc123",
  "name": "web_search",
  "input": {}
}
```

An ordinary `tool_use` block is looser by comparison: its `name` is a string of 1 to 200 characters, and its `id` pattern requires no prefix.